Input token cost in Anthropic's content moderation estimate for Claude is derived from character counts. One billion posts per month at 100 characters each make 100B characters. Assuming 1 token per 3.5 characters, that equals 28.6B input tokens, or 28,600 MTok (millions of tokens). The resulting input cost is $2,860 USD on Claude Haiku 5.5 and $143,000 USD on Claude Opus 5 or Claude Opus 4.8. Actual costs might differ from the estimate.